**Q: My understanding is that `latest_version_id` on an `anthropic_skills` item is never missing, so I don't need a fallback for a skill with no versions. Have I got that right?**

Yes. In the `items` of the Anthropic Terraform provider's `anthropic_skills` data source, `latest_version_id` is always set, and the reason is that a Skill holds at least one version. There is no case of a Skill without a version to handle.

The attribute is a read-only String containing the ID of the newest Skill Version. That is the version which `latest` references resolve to, so reading `latest_version_id` tells you exactly which version a reference to `latest` points at. It is separate from the item's `id` attribute, which identifies the skill itself rather than one of its versions.